**Administering an organization from Python code**

Organization chores such as reading rate limits, provisioning service accounts, auditing API keys, creating workspaces and inviting users can be done programmatically. The interface for them is the Admin API, which an August 2026 Claude Cookbook recipe titled "Manage your organization with the Admin API" demonstrates in Anthropic's Python SDK. Python code reaches it through the `beta` namespace of the client, at this path:

```python
client.beta.organization
```